`stop_reason == "refusal"` on a message thread reply (beta, Messages API) means that thread should not be continued. Clear the saved previous message id and keep the refused turn out of your history. On the next turn, omit or rephrase the refused messages. If a `tool_use` is pending, it still needs its `tool_result`. In hand-written Python, the check comes before any history update:

```python
if reply.stop_reason == "refusal":
    previous_id = None
    return reply
history.extend(new_messages)
```